Orders from a bakery's custom-cake chatbot feed straight into the kitchen's ticket printer. The Java developer wants the arguments in Claude's tool calls held strictly to the declared fields for size, flavour and pickup day, and is searching the SDK jar for a class with "strict" in its name.

The feature to use is strict tool use on the Claude API. In the Anthropic Java SDK, its types are `Tool`, which defines the tool, and the nested `Tool.InputSchema`, which describes the tool's input. Strict tool use is non-beta, so the chatbot sends its requests with `client.messages()` and imports from `com.anthropic.models.messages` rather than reaching for the `BetaTool*` classes of the beta package. If a builder method's name is unclear, `javap -classpath <jar>` on the class lists its members quickly.